**Before installing a plugin on an SSH host that Claude Desktop uses**

Installing a plugin on the remote machine of a Claude Desktop SSH session happens in a terminal on that machine, so check that the terminal can run Claude Code. Having used Desktop sessions on the host doesn't guarantee it, because your `PATH` doesn't include the copy of Claude Code that Desktop put there. When the shell can't locate the `claude` command, set up Claude Code on that machine, and add the plugin after that.